A neuroscientist's gene expression run has finished and left a results directory full of folders. She only wants the tables that say how much each gene was expressed. The nextflow-development skill in Anthropic's bio-research plugin lists the key outputs of each nf-core pipeline in Step 6, Verify Outputs. For the rnaseq pipeline, which processes RNA-seq data, it names two files:

```
results/star_salmon/salmon.merged.gene_counts.tsv
results/star_salmon/salmon.merged.gene_tpm.tsv
```

The first file, `salmon.merged.gene_counts.tsv`, holds the gene counts. The second, `salmon.merged.gene_tpm.tsv`, holds the TPM values. Both sit in the `star_salmon` folder, which carries the name of the aligner that the skill recommends for rnaseq. The paths begin with `results` because the skill's run command uses `--outdir results`. Under the skill's disclaimer, she remains responsible for verifying the analysis results.